On Friday, Jonas registered a URL to receive Claude API organization events and closed his terminal without saving the output. On Monday he needs the secret that Anthropic signs deliveries with, and reading the endpoint back does not show it.

When `POST /v1/organizations/webhooks` creates an organization webhook endpoint, the response includes `signing_secret`, a value with the prefix `whsec_`. Anthropic signs deliveries to that endpoint with it. No read returns the secret, so it has to be stored at the moment it is received. Since Jonas lost his copy, his option is to replace it by regenerating the signing secret.

His setup script should save `signing_secret` straight from the creation response. Organization webhook endpoints are in beta, require `anthropic-beta: webhooks-2026-10-07`, must be turned on by Anthropic for the organization, and are unavailable with HIPAA readiness enabled.